A latency change that costs money is not automatically ruled out for a Claude application that must not get more expensive. It can be combined with a saving, such as moving to a smaller model or producing fewer output tokens, and judged on the combined per-task total. The combination is accepted only when measurement puts that total at or below today's and quality has held; otherwise the paid change is described with its price. This is how the `/claude-api latency-optimize` workflow reads its "no extra cost" limit.